`/claude-api build-eval` is the flow that comes first when a Claude-powered app has no eval. An eval here means a command-line script that runs the app on a fixed set of prompts and prints a score. Hill-climbing, the loop of running the eval, changing the app and running again, stops at its first step if no such script exists, because without measurement the work is just editing and hoping. The developer returns to `/claude-api hillclimb` once two things are available: the script and a baseline number.